# Questions and Answers: Data Sources for Anthropic's Customer Support Plugin

**Where does the plugin get ticket history?**
Anthropic's Customer Support plugin includes MCP connections, which link it to outside tools, and the one for the support platform is Intercom. It supplies ticket history and customer conversations.

**Which connection holds account information?**
HubSpot is the included CRM, used for account details and contact information.

**What about internal material?**
Guru and Notion are the knowledge base connections, covering internal documentation and runbooks. Slack, the chat connection, gives access to internal discussions and customer channel context. Bug reports and feature requests come from Atlassian, the project tracker.

**Is email covered?**
Yes. Microsoft 365 is the email and cloud storage connection, included for customer correspondence.

**Which tools does the README recommend connecting?**
It names three kinds for the best experience: a support platform, a knowledge base and communication tools.

**Can the plugin be used with nothing connected?**
It can, but the user has to supply customer context manually. Take `/draft-response`, the command that produces a professional customer-facing response tailored to situation, urgency and communication channel. With no tools connected, the customer context for that draft has to come from the person typing the request.

**What if a team uses different products, or sees a placeholder it does not recognize?**
The plugin's `CONNECTORS.md` file handles both cases. It lists alternative tools in each category and is the reference for unfamiliar placeholders. It is also where a user checks which tools are connected.